**Q: Our operators code half their stops as "Other." I figure that will just be the top cause in the Claude for Manufacturing downtime report?**

It won't appear in the cause ranking at all. The daily-production-report skill in Claude for Manufacturing tells Claude to first count the events and minutes coded `Other` or left blank and state that share as its own finding, for example: "18 of 39 events, 46%, carry no usable reason code." Only the named reason codes are then ranked, with the caveat that the picture is incomplete by that share. According to the skill, a priced table with `Other` in row 1 tells the meeting that the plant's biggest problem is a word, and it is the single most common way this report has been wrong.